Self-hosting and Legacy ZDR are two conditions that go together in the single exception to a data handling rule. ZDR stands for zero data retention. Outside the case of self-hosted Managed Agents under Legacy ZDR, agents and the built-in tools of their agent toolset are not eligible for it. The product under this rule is Claude Managed Agents, currently in beta.